Kofi wrote one type definition for model settings and reused it for both the outgoing request and the incoming reply. His parser then failed on the effort value, finding an object where it expected a string.

The two shapes differ in Anthropic's Create Agent example (`POST /v1/agents`, Claude API Managed Agents beta, header `anthropic-beta: managed-agents-2026-04-01`). The request sends `effort` as a plain string:

```json
"model": {"id": "claude-opus-5-5", "effort": "high", "speed": "standard"}
```

The sample response returns `effort` as an object with a `type` field, inside a `model` object that also has `id`, `inference_geo` and `speed`:

```json
"model": {
  "id": "claude-opus-5-5",
  "effort": {"type": "low"},
  "inference_geo": "inference_geo",
  "speed": "standard"
}
```

Kofi fixes his parser by defining a separate response type that reads the level from `model.effort.type` and includes `inference_geo`.